**Q: I administer our Sisense instance. My understanding is that the Claude connector respects each person's existing permissions and can't change our dashboards or models. Have I got that right?**

Yes, according to Sisense's listing in the Claude marketplace. Every request made through Sisense MCP runs as the signed-in Sisense user, and existing permissions and data security apply unchanged. The connector never creates, edits or deletes dashboards, widgets, models or data in Sisense; dashboards that users build in the chat remain drafts there. One action does have an effect outside the conversation: running a Pulse on demand sends its notifications if it fires.